**The `x-whenUnreadable` annotation**

`x-whenUnreadable` is an annotation on keys in the published JSON Schema for Claude Desktop bootstrap responses, the configuration documents that an organization's bootstrap server returns. It states what the app does when a key's value is invalid:

- `{"applies": <value>}`: the app applies that value.
- `{"unusable": true}`: the app treats the key as set but unusable. An invalid `managedMcpServers` list, for example, keeps the tools of plugins' servers blocked.
- No annotation: the app treats the key as unset.